**At what point does the sourcing skill in claude-for-manufacturing actually write down which supplier won?**

It writes it when the buyer says so. In Anthropic's claude-for-manufacturing plugin (GitHub repository anthropics/claude-plugins-official), the supplier-bid contract defines a selection record, and the `supplier-quote-request` skill writes it once per decision. The moment is specific: the buyer names the bid they chose, after the comparison of bids was on screen. The step follows the *Supplier send and selection* gate in the plugin's `approval-gates.md`. A recommendation from the skill does not count as a selection record, because the contract's rule is that the buyer decides and the skill records the decision.